The thesis-tracker skill in Anthropic's anthropics/financial-services repository uses the word catalysts for upcoming events that could prove or disprove an investment thesis. Earnings, product launches and regulatory decisions are its examples. Step 4 of the skill's workflow tracks these events in a catalyst calendar, a four-column table that starts from this blank template:

```markdown
| Date | Event | Expected Impact | Notes |
|---|---|---|---|
| | | | |
```